**`--platform linux/arm64` in the Long-Horizon Coding Agent demo**

`--platform linux/arm64` is the `docker build` flag that the deployment checklist of Anthropic's Long-Horizon Coding Agent demo uses when building the agent's image. It makes `linux/arm64` the platform the image is built for. The checklist, found in LEARNINGS.md of the archived repository anthropics/riv2025-long-horizon-coding-agent-demo, gives the full command as follows, where `<ECR_URI>` is the deployer's ECR repository URI:

```bash
docker build --platform linux/arm64 -t <ECR_URI>:latest .
```